Requests that still succeed after spending has crossed a limit on Claude Models on Google Cloud (Anthropic managed) reflect a counting delay, since recent usage can need a few hours to register. The same lag applies to the tier's monthly spend cap, and usage during it is billed. Discounts aren't subtracted in the tally, which uses list prices. When counted spend reaches a limit you configured, requests return the spend limit error.